# Decision Guide: Repository Skills or the Skills API for a Managed Agent?

A skill is a set of instructions in a `SKILL.md` file that an agent loads for a particular task. An agent in Claude Managed Agents (beta, flag `managed-agents-2026-04-01`) can get skills by upload to the Skills API or by discovery from a mounted GitHub repository. Three questions show whether repository discovery fits.

**Do the skills already live in the repository?** Teams that write skills for Claude Code keep them under `.claude/skills/<skill-name>/SKILL.md`, versioned beside the code they describe. Repository discovery suits this situation. Uploading each skill to the Skills API and pinning versions on every agent repeats work already done, and the uploaded copies drift the moment someone edits the repository.

**Is the environment hosted by Anthropic?** Discovery works only on `anthropic_cloud` environments. A self-hosted sandbox does not clone GitHub repositories, so repository discovery is not available there.

**Should the skills match a branch?** The `github_repository` resource that mounts the repository checks out a ref, and discovery follows it. The agent receives the skills on the branch that was checked out, and a different branch with different skills produces a different set.

When all three answers are yes, mount the repository in the session. At session start the harness scans the root `.claude/skills/` directory and places each skill's name, description and sandbox path in the agent's system prompt. Nothing is uploaded, the agent needs no `skills` field, and there are no versions to track, because the skills come with the repository and are not part of the agent definition.